On a feature branch, Ingrid edited `.claude/classifiers/change_risk/def.yml` and opened a pull request. The check came back titled **A classifier definition is not valid**. Her first thought was to open a second pull request against the default branch to repair it.

She doesn't need one. The title comes from Claude Approvals, the check on GitHub pull requests that reports who still has to approve, and the fix for this title goes in the same pull request. The refusal messages are under **Policy files in this change**, in the check's summary.

The same fix applies when the title is **This change breaks a policy file** and a policy file names the classifier: correct the classifier's definition in that pull request. Ingrid reads the messages, edits the `def.yml` on her branch and pushes. A different title, **A classifier's definition cannot be used**, is the one that points to the default branch.